**Claude profiles on Max plans**

Claude profiles and usernames are a beta feature of Claude that gives a subscriber a unique @name and a personal page for sharing artifacts. On December 15, 2026, Anthropic announced that the feature had come to Max plans in addition to Ultra plans. With that change, people subscribed to Max could set up a profile of their own. The feature remained in beta at the time of the announcement.